**Briefing for a team bringing an existing agent to the Claude Agent SDK**

*Subject:* recipes in Anthropic's `anthropics/claude-cookbooks` repository (folder `claude_agent_sdk`) that deal with porting, monitoring and deployment.

*Porting.* Recipe 04, "Migrating from the OpenAI Agents SDK" (`04_migrating_from_openai_agents_sdk.ipynb`), ports an OpenAI Agents SDK application to the Claude Agent SDK. One example, an expense-approval agent, carries the whole notebook, and both SDKs run live. Each primitive is mapped to its Claude equivalent, including `@function_tool`, guardrails and `Runner.run`. The single-agent port covers custom tools, input/output guardrails, multi-turn sessions and durable resume.

*Interface choice and telemetry.* The same recipe sets out when to use the stateful `ClaudeSDKClient` and when to use the stateless `query()`. It also shows how to wire the SDK's OpenTelemetry export into an observability stack the team already has.

*Operational systems.* Recipe 03, "The Site Reliability Agent," reaches such systems through a Model Context Protocol (MCP) tool server that runs as a JSON-RPC subprocess and provides 12+ tools across metrics, infrastructure, diagnostics and documentation. Error rates, latency and DB connections are monitored with Prometheus PromQL queries. PagerDuty and Confluence are optional and are enabled by registering MCP tools conditionally.

*Deployment.* Recipe 07, "Hosting Your Agent," takes the research agent from recipe 00 through three tiers of operational maturity. Docker provides local and single-VM hosting for the dev loop and internal tools. Modal provides managed serverless hosting with a URL and scale-to-zero. Kubernetes provides multi-tenant deployment in your own cluster. The agent code, container image and HTTP interface stay identical across all three.